`FIRST_RUN_BUDGET_USD` and `FOLLOW_UP_BUDGET_USD` split the spending cap in `scheduled_review.py`, the Python script of the Claude Cookbook scheduled repository reviewer built on the Claude Agent SDK. The first constant limits the baseline review, and the second limits every follow-up, the same way the turn caps are divided. The budget serves as a runaway backstop. A schedule multiplies the follow-up cap: at the defaults, a nightly job's worst month comes to about 30 × $0.50 = $15, plus an occasional cold rebuild of the baseline. The recipe's recorded runs cost a few cents each.